**Q: I was planning to watch `updated_at` from `anthropic_beta_memory_stores` to detect when an agent writes new memories. That timestamp moves whenever the contents change, doesn't it?**

No, changes to a store's memories don't update it. In the `anthropic_beta_memory_stores` data source of the Anthropic Terraform provider (public beta), `updated_at` is a String giving the time the memory store was last changed, in RFC 3339 format. It tracks the store itself: changing the store's `name`, `description` or `metadata` updates the value, and archiving the store does too. An agent could therefore add or edit memories in a store while `updated_at` stays the same, so the attribute won't detect those writes.